# Decision Guide: Three Choices When Building with Zoom's UI Toolkit

The Zoom plugin for Claude has a "Common Issues" troubleshooting page for the Zoom Video SDK UI Toolkit (Web). Several of its entries come down to a choice that a developer makes early in a project.

**Prebuilt interface or custom layout?**
One entry is headed "I Need Granular UI Components". The page answers that the UI Toolkit is optimized for fast, prebuilt UI and is not meant to expose every internal tile or control as a first-class primitive. A project that can work with the prebuilt interface fits the toolkit. A project that needs a fully custom layout should, the page says, use the raw Zoom Video SDK and build its own UI.

**Server or client loading?**
In apps that use server-side rendering (SSR) or Next.js, errors such as "window is not defined" can appear. The page's fix is to load the toolkit only on the client, with a dynamic import inside a client component.

**Meeting SDK or Video SDK credentials?**
The toolkit calls for Video SDK credentials and a JWT (JSON Web Token). Supplying Meeting SDK credentials or a Meeting SDK signature instead is one of four common reasons that the page gives for a session not joining. The other three are a `videoSDKJWT` that is missing or invalid, a JWT that has expired, and a mismatch in the session name or passcode.

| Situation | What the page directs |
|---|---|
| Fully custom layout needed | Raw Zoom Video SDK, with UI built by the developer |
| "window is not defined" | Client-only loading by dynamic import |
| Meeting SDK credentials or signature in use | Video SDK credentials and JWT instead |